A linter at a music-lesson scheduling company flags one trust-policy statement for lacking an external ID, and the developer is about to tell a customer to patch it. The statement does not grant entry to the role.

`AnthropicRolesNameTheirPurpose` belongs to the transcripts and review roles in the Enterprise Frontier Safeguards (EFS) Terraform setup file for Amazon S3 on Claude Platform. Its only action is `sts:SetSourceIdentity`, which lets a caller name its purpose. The caller must be in Anthropic's AWS organization (`aws:PrincipalOrgID`), match the role's caller pattern, not be a role under a path, and set a source identity the role allows. There is no `sts:ExternalId` condition on it.

The external ID check is on a separate statement, `AnthropicRolesAssumeWithExternalIdAndPurpose`, which allows `sts:AssumeRole`. The published copy showing both is for review only; the customer runs the file from the **Connect storage** dialog box.